**Default OAuth behavior of the MCP Inspector CLI**

`mcp-inspector --cli`, the command-line client of the Model Context Protocol (MCP) Inspector, signs in by default with the same loopback OAuth flow that the Inspector TUI uses. It opens a browser and then waits for a callback on localhost, a step that a CI job can't complete. The CLI has a safeguard for unattended runs: when neither `--stored-auth-only` nor `--use-stored-auth` is passed and there is no TTY (interactive terminal) on stdin or stderr, it fails fast with the error code `auth_required` rather than waiting fifteen minutes for the callback.